**Big company, built a Cowork plugin. Recommended way to share it internally?**

Use your organization's private marketplace. Inside a larger company, that is the recommended route for sharing a Claude Cowork plugin. The private marketplace is a catalog of company-approved plugins, and an admin manages it.

Once your plugin is published there, colleagues see it in their Directory, labeled as coming from your company. One caveat applies: whether you can use this route today depends on your admin, because some organizations already have a marketplace running and others haven't set one up yet.